# Troubleshooting the Manage access screen for Claude Enterprise smart reports

**Manage access** is the button under **Analytics > Smart reports** that lets you name delegates, meaning non-admin members who can run smart reports on assigned groups, departments or cost centers.

**The button is missing.** It appears only for Owners, Primary Owners, and custom roles holding both **Analytics** and **Identity & Access**. A custom role with just one of the two permissions is not enough.

**A person is greyed out under Add people with the label Not on Custom roles.** Delegates need the **Custom roles** access level, which is set per member. Change it in **Organization settings > Members**, then close **Manage access**, reopen it, and add the person.

**An existing delegate's row shows a Not on Custom roles badge.** Their access level was changed after you added them. Set it back in **Organization settings > Members**.

**A row shows Needs the permission.** None of the person's roles grants permission to run smart reports. One cause is removal from the smart reports delegates group. Click **Add to the Smart Reports delegates role** on the row to put them back. If the automatically created role has itself lost the permission, restore it in **Organization settings > Roles** first.

**Clicking "Close" asks "Close without saving?"** Either someone in the list has no scope yet, or their latest change couldn't be saved, so their access isn't stored. Changes on this screen normally save immediately and display "Saved." Adding a name alone saves nothing, so choose a scope for that person before you leave.